The smallest valid row in a hillclimb eval set (claude-api skill, state schema v2) carries a string identifier, a string prompt and a map from variant ids to lists of per-repetition results. A variant's list is allowed to contain nothing:

```json
{ "id": "case-1", "prompt": "Summarize this changelog.", "results": { "baseline": [] } }
```

Four more fields can be added or left out: `split`, `tags`, `meta` and `attachments`. The schema names this row type `Example`, and each entry in a variant's list is a `RepResult`.